**Outbound routes for Chat content in Claude Desktop on 3P**

Chat conversation content in Claude Desktop on third-party (3P) leaves the device by these routes:

- Inference requests to the configured provider
- Queries to the configured web search backend, and web access that the egress configuration allows
- Sandbox network access
- Connector tool calls permitted by `toolPolicy` and the user's approvals
- Telemetry to the organization's own collector, if content capture is enabled
- Zip files that users export, if export is on, and any copy the administrator makes
- Memory dumps that Windows Error Reporting can upload
- Hooks and mods of plugins that the conversation loads